**The `PermissionDenied` hook in Claude Code**

`PermissionDenied` is a hook added in Claude Code 2.1.89 that fires after the auto mode classifier denies an action. The hook can tell the model it may retry by returning:

```
{retry: true}
```

That release also changed what users see: a command denied in auto mode shows a notification and appears in the `/permissions` → Recent tab, where pressing `r` retries it.